Region `us-east-1`, service `service` and date `20150830T123600Z` are the signing values shared by a whole set of AWS Signature Version 4 (SigV4) test vectors in the Anthropic Sandbox Runtime (srt) repository. Alongside them goes one credential pair, `AKIDEXAMPLE` and `wJalrXUtnFEMI/K7MDENG+bPxRfiCYEXAMPLEKEY`, which are the fixed example credentials of the official `aws-sig-v4-test-suite`. The vectors that all sign with this single combination are the ones in `test/fixtures/aws-sigv4-suite` of anthropics/sandbox-runtime.